When writing up a failed beta request, an engineer typically wants both the beta name that the Claude API refused and the ID of the call. These sit at different depths of the `400` body. The ID, a string beginning with `req_`, is at the outermost level, beside the `error` object, under the key `request_id`. The refused name is one level down, wrapped in backticks right after the opening words "Unexpected value(s)". That sentence about the `anthropic-beta` header is the content of `error.message`.